**`still_queued` is empty. Safe to conclude nothing more will run? Also, I sometimes see IDs in there that aren't mine.**

An empty array is no such guarantee. In the TypeScript Agent SDK's interrupt receipt (Claude Code v2.1.205 or later), `still_queued` includes only messages that were enqueued with a UUID, and only those on the main thread. Messages addressed to a subagent are out of scope.

Unfamiliar IDs are normal too. The list can contain UUIDs your client never sent, for example triggers from session-scoped scheduled tasks. Skip any UUID you don't recognize instead of raising an error. All of these caveats apply equally to the receipt's optional `cancelled` list.